**`sec-default@builtin` in Claude Code's `prependPlugins`**

`sec-default@builtin` is the id that keeps Claude Code's built-in guard, a policy mod loaded ahead of users' mods, in a managed `prependPlugins` list. Setting `prependPlugins` in managed settings replaces the default list rather than adding to it, so the administrator has to name the guard explicitly. No `enabledPlugins` entry is needed for it, because the guard ships inside Claude Code.

```json
"prependPlugins": ["acme-guard@acme-tools", "sec-default@builtin"]
```